Two terminal windows were open on Kwame's desk. In one he had set the switch for Amazon Bedrock's Mantle endpoint; in the other he had started Claude Code. The data engineer couldn't see why Claude Code behaved as though nothing had changed, and `/status` showed no `Amazon Bedrock (Mantle)` label.

That missing label means `CLAUDE_CODE_USE_MANTLE` isn't reaching the running Claude Code process. There are two ways to get it there. The first is to confirm the variable is exported in the very shell from which `claude` is launched. The second is to define `CLAUDE_CODE_USE_MANTLE` inside the `env` block of the Claude Code settings file. After either fix, Kwame can run `/status` and look for `Amazon Bedrock (Mantle)` to confirm.